After inheriting a colleague's half-finished protocol folder, a clinical research coordinator wants to check that nothing is missing before the statistical and operational parts get written.

Step 4 of the clinical-trial-protocol skill, from Anthropic's life-sciences repository, generates protocol Sections 8-11 and lists six required files:

- `waypoints/intervention_metadata.json`, which must contain the `protocol_template` field from Step 2
- `waypoints/01_clinical_research_summary.json`
- `waypoints/02_protocol_foundation.md`, holding Sections 1-5 from Step 2
- `waypoints/03_protocol_intervention.md`, holding Sections 6-7 from Step 3
- `waypoints/02_protocol_metadata.json`, which must show `step_3_status: "completed"`
- `scripts/sample_size_calculator.py`, used for the sample size calculation

Presence alone is not enough for two of them. The coordinator should open `intervention_metadata.json` to confirm the template field is there and `02_protocol_metadata.json` to confirm the status value.